The only lawyer at a small company wrote down very little about what counts as a serious or likely loss when she set up her tools. Now a contract claim has arrived and she has to rate it anyway. The `/matter-intake` skill in the litigation-legal plugin (anthropics/claude-for-legal) covers this case.

Its risk triage normally rates severity and likelihood against the house risk calibration kept in `~/.claude/plugins/config/claude-for-legal/litigation-legal/CLAUDE.md`. When that calibration is thin, the skill's instruction to Claude reads: "don't fake precision. Use the user's gut and note the thinness."

The rating for her claim therefore rests on her own judgment, and the intake notes that the calibration behind it was thin.